A science teacher worries that a chatbot will hand a seven-year-old the same paragraph it gives a sixteen-year-old, and will simply do the homework for both. RileyBot, a K-12 learning assistant powered by Claude, addresses this by integrating with school management systems, the software where schools keep their student records. Through that link RileyBot knows each student's age, classes, teachers and learning needs. According to Anthropic's case study, this information lets Claude in RileyBot give age-appropriate responses and accommodate a student's learning needs. It also offers helpful instructions that guide students to the answer rather than just giving it to them. So the younger and older pupil get responses suited to their age, and each is steered toward working the problem out.